Two savings figures sit in the draft changelog of a warehouse-robot task planner that runs on the Claude API: one from the cheapest eval pass during the search, and a smaller one averaged over fresh reruns. The fresh-run mean is the one to publish. Cost reductions from an eval-driven search are reported as fresh-run means, never as the favorable end of a spread.

One measured frontier-hard migration shows the gap. On fresh-run means, the winning configuration read -46% versus the same model's high effort setting and -43% versus the old-model baseline. The single cheapest selection pass read -50% and -48% on those comparisons. Both arms were costed from the eval harness's own token ledger, and under API billing the reductions ran a few points smaller. The changelog should therefore give the mean of the fresh runs and state its billing basis.